Three candidate prompts are on the table for a video-streaming service's code reviewer, which runs on Claude Opus 4.8. Each engineer prefers their own draft, and the argument has so far rested on reading a few sample outputs.

Measurement settles this. When changing a code-review prompt for Claude Opus 4.8, iterate against a subset of your evals or test cases and validate that recall or F1 score has really improved. Recall is the share of known bugs that the reviewer reports, and F1 combines recall with precision, the share of reports that are real.

The check matters because wording moves these numbers. A phrase such as "only report high-severity issues" typically raises precision with Claude Opus 4.8 while measured recall can fall. The team can pick a slice of its test cases with known bugs, run all three drafts, compare scores, revise and repeat.